# Test plan for a parser that reads streamed structured outputs from Claude

Structured outputs on the Claude API hold Claude to a schema. They come in two forms: JSON outputs, configured with `output_config.format`, and strict tool use, enabled with `strict: true` on a tool. Both can be streamed, and the size of the pieces might change, so the parser should pass every case below without assuming a chunk length.

**Case 1: field-by-field delivery.** Feed a JSON output that grows by one key and its value at a time, which is the normal pattern. Expect the partial object to update after each pair.

**Case 2: a long description.** Simulate a string that, once past its first 200 bytes, continues word by word. Long strings usually behave this way, so the parser must tolerate an unclosed string.

**Case 3: whole values.** Deliver each of these in one piece: a list of strings, a list of numbers, and strings constrained by `enum`, `const`, `format` or `pattern`. Add a long unconstrained string in one piece too, because any long string can arrive whole on Amazon Bedrock and on Claude Models on Google Cloud (Google managed).

**Case 4: strict tool inputs, two timings.** Run the same tool call twice. In the first run the parameters appear one by one; in the second, the full input shows up only when the call ends. Either can happen, and both should yield the same arguments.

**Case 5: an early ending.** End the stream as a refusal or the token limit might. The parser must read the stop reason from the `message_delta` event and decide from it before the output is used.